To keep 10 minutes of emitted events, with at most 10,000 for each event type, an MCP server author sets two limits on the SDK's ring buffer, the memory from which poll requests for emit-only event types are answered. The non-normative appendix of SEP-3415, the MCP Events Extension created 2026-10-05, shows this in Python: the time limit is `max_age`, the per-type cap is `max_events`, and both belong to `EmitBuffer`.

```python
server = MCPServer(emit_buffer=EmitBuffer(
    max_age=timedelta(minutes=10),  # retention time
    max_events=10_000,              # cap per event type
))
```